**Plugin type renames in Anthropic C# SDK 13.21.0**

The error and details types for `plugin_name_taken`, `registration_pending`, `scan_failed`, `scan_pending`, `skill_name_taken` and `unsupported_charset` lost their Beta prefix and left the beta namespace in Anthropic C# SDK 13.21.0 (2026-12-14), which affected beta plugin callers. Plugin types formerly nested under each use became shared named types. Names for the gitlab marketplace source and cli component type adopted each language's spelling of GitLab and CLI. Names with sha followed each language's spelling of SHA: `commit_sha` and `last_sync_read_sha` on plugin marketplaces, and `sha` on the beta Managed Agents commit checkout.